Pre-registration and Dynamic Client Registration (DCR) were the two client registration approaches that the Model Context Protocol (MCP) supported when the proposal SEP-991 was written (created 2025-07-07). Pre-registration required client developers or users to register a client manually with each server. DCR allowed just-in-time registration: the client sent its metadata to a register endpoint on the authorization server. This describes MCP at the time of the proposal, and the current specification defines today's requirements.